**What belongs in Claude Tag memory, and what doesn't**

Claude Tag memory, the notes Claude keeps for a Slack channel, works best when it holds stable facts and not a running log of events. Saved instructions should be short, because long entries crowd out everything else. Longer playbooks belong in a repository that Claude can read. A runbook, style guide or review checklist can be linked in the channel or stored where Claude can read it, instead of having its contents described again in memory.